**Q: My Claude Code mod's `tool.call` hook fails on every tool call, but I only saw one error line. Did it start working again?**

Probably not. When a hook in a Claude Code mod throws, runs past its time limit, or returns a result of the wrong shape, Claude Code skips it and writes a line with the mod's name, the event, and the reason:

```
first-mod: tool.call hook skipped: threw Error: boom
```

You get that line once per event and kind of failure, and it doesn't repeat until the mod reloads, so silence afterward proves nothing. The debug log records every occurrence. Start the session with `claude --debug` to get one, check how often the hook fails, and fix the error that the reason names.